**Decision guide: can a skill report this figure?**

The skills in Anthropic's Small Business plugin share a test, written in `small-business/shared/absent-is-not-zero.md`, for any number returned by a connected tool. Before reporting it, the skill considers what would produce this figure in a healthy business and what would produce it in broken data. The branches below apply that test.

**If the value is zero, empty or `null`:** decide which reading is plausible, because zero and absent are different facts and, in the file's account, most APIs conflate them. A revenue field of `0.0` is more likely a data provider with no figure, which is common, than a company with no revenue, which is rare. When zero is implausible, read it as unknown and say unknown.

**If a search returns nothing:** cross-check first, since a failed query and an empty result look identical. When a label search returns zero but the label itself reports messages, the fault lies with the query and not the mailbox. In one recorded case a label search by ID returned nothing while 201 real inquiries sat under that label. "No results" is a claim about the business and gets the same scrutiny as any other claim.

**If two counts disagree:** treat the gap as a finding rather than a rounding error. Two endpoints that describe the same thing and differ by an order of magnitude are not measuring the same quantity. State which was used and why. In the file's example, Shopify's inventory report shows far fewer units sold than its sales report, which suggests that tracking is off on most variants; sales figures then serve for velocity (the rate of selling) and inventory figures only for stock on hand.

**If the healthy and broken explanations cannot be separated:** say so, and do not choose between them.